**A defensible price versus a bare total**

A price can be defended when its parts are tied to their origins, for instance material costed at what the plant actually paid on a named purchase order, with a scrap percentage added. A total alone is treated as useless. One worked illustration splits a $14,720 quote so that $6,100 is material at the June price on PO-8841, plus 8% scrap. That reasoning comes from `quote-build`, the Claude for Manufacturing skill that tells Claude to show the cost basis every time.